# Error codes of Get Project Tag Key

Get Project Tag Key, the beta Claude API endpoint at `GET /v1/organizations/apps/project_tag_keys/{project_tag_key_id}` for eligible Claude Enterprise organizations, lists two specific error codes. Each one appears as the value of `error.details.error_code` in the response body:

- `cmek_key_disabled`, with HTTP status 400
- `sandbox_egress_restricted`, with HTTP status 403

Like any method, the endpoint can also return the API's general HTTP errors, so these two codes are not the only possible failures.